**Q: I work in marketing and heard that Anthropic's marketers can check their own copy for legal problems before Legal sees it. How does that work?**

Anthropic's legal team built the Marketing Material Self-Review Tool for this purpose. It lets the company's go-to-market employees check their own content before they send it to Legal for final review. A marketer pastes the draft into a Claude Project, and Claude analyzes it using a skill that captures the legal team's historical guidance and its review framework. The self-check comes before Legal's final review, which still takes place, as Anthropic describes in its guide "How Anthropic's Legal team uses Claude."